A bare "Company data" attribution fails review in an initiation report. Figures need a named document and its date, tables need a document reference, and key statistics in the body text need footnotes giving their sources. At the end, a "Data Sources & References" page gathers everything used, organized into categories like SEC Filings and Earnings Transcripts, with a date for each entry and a clickable hyperlink where applicable. The initiating-coverage skill's quality checklist in Anthropic's anthropics/financial-services repository flags these citation rules as critical.